**Filling PDF forms in a live viewer**

The PDF Viewer plugin, kept in Anthropic's GitHub repository anthropics/knowledge-work-plugins, lets a user view, annotate and sign PDFs in an interactive viewer. One of its commands, `/pdf-viewer:fill-form`, handles fillable forms. Its description reads "Fill PDF form fields interactively with live visual feedback", and its argument hint, `[path-or-url]`, shows that it accepts an optional file path or URL.

The command presents itself as an alternative to programmatic form filling and gives three reasons for choosing it.

The first is visual confirmation. The user watches each value land in the right box and does not have to rely on a success message alone.

The second concerns fields that are unnamed or unlabeled. According to the command file, many real-world PDFs have fields with machine names like `Text1` or `Field_7`, and some fields have no name at all. The words that a person reads, such as "Date of Birth" or "SSN", are printed next to the field on the rendered page and are absent from the field's metadata. The command therefore directs Claude to take a picture of the page with `get_screenshot`, see what each field actually is, and then fill it by name.

Easy correction is the third reason. A user who spots a wrong value can edit or clear the field directly in the viewer, where fields can also be dragged. The user can instead ask Claude to run `fill_form`, the action that writes values into fields, again with new values.